**Keeping a plugin from replacing auto mode's classifier**

Just before auto mode in Claude Code consults its classifier, a plugin's allow could win a call that `tool.check` had held. To prevent this, an allow from a person's plugin is never accepted in place of the classifier, even at a dialog, since nothing in the event reveals whether a server's ask rule or a classic hook's ask brought the call there. The guard reuses the two runs and the `allowModsToOverrideDenyRules` option from `tool.check`. It is the sec-default mod's handling of the `tool.judge` event.